A `catch (AnthropicServiceException e)` clause handles every error response that the Claude API sends to an application using the Anthropic Java SDK. One clause is enough because each exception that the SDK throws for an error response extends `AnthropicServiceException`. An error response is not the only way a request can fail, though. A connection failure throws as well, and its exception is a subclass of the broader `AnthropicException`. In the example, `client` is an `AnthropicClient` and `params` is a `MessageCreateParams`.

```java
try {
    Message message = client.messages().create(params);
} catch (AnthropicServiceException e) {
    // The API returned an error response.
} catch (AnthropicException e) {
    // Another failure, such as a connection failure.
}
```